`tool_choice` values allowed alongside thinking vary by thinking mode on the Claude API. Under manual extended thinking, the legacy mode set with `type: "enabled"`, the supported values are `{"type": "auto"}`, which is the default, and `{"type": "none"}`. Under adaptive thinking (`type: "adaptive"`), forced tool use, where the request requires a tool call, is accepted too, apart from certain models that Anthropic lists as exceptions. Where it is accepted, the forced call skips thinking.